**Decision guide: does your product need a Claude Platform OAuth app?**

Claude Platform OAuth, currently a Beta Service, lets people approve a product's requests with their Claude account. An OAuth app is the product's registration with Anthropic. The questions below sort out whether you need one and what else is required.

*Are you calling Claude for your own product with your own organization's credentials?* If that describes the whole integration, skip the OAuth app. It is not required for this case.

*Do you want users to register and log in with their Claude account?* The feature that fits is Signing in with Claude. You set up an OAuth app for sign-in, and then you let people sign up from your connector or sign in from your product. Making the app available to any Claude user takes one more step, which is publishing it for review.

*Do you want customers to cover the Claude usage that happens in your product?* The feature that fits is Linked billing, where each customer pays through its own Claude organization. Check three prerequisites before committing:

1. You have an OAuth app.
2. You have an identity provider that issues tokens to your back end.
3. Your customers have a Claude organization that pays Anthropic directly.

The first two items are work on your side. The third depends on the customer, so a customer without an organization that pays Anthropic directly does not meet the requirement, however complete your own setup is.